**Splitting a game studio's traffic**

A game studio uses Claude for two jobs: an internal coding assistant and a generator for background character dialogue. The platform engineer wants the assistant's encrypted prompts and responses to land in the studio's own bucket, while dialogue generation continues as it does today. His first sketch is a proxy that toggles the behavior per call.

Separate workspaces are what Claude Platform provides for this. Enterprise Frontier Safeguards (EFS), the beta Zero Data Retention offering for eligible organizations, applies to every request in a workspace where it has taken effect. To use EFS for only part of the traffic, he configures EFS on one workspace for the coding assistant and keeps dialogue generation in another. The Developer API key or workspace ID that each service sends decides which workspace its requests use.